Requests that share a prompt prefix but arrive more than 5 minutes apart can outlast the default cache entry on the Claude API. Keeping the prefix available for longer means paying more to write it. Claude Sonnet 5.6 shows the gap: against $2 per million base input tokens, the default 5-minute write costs $2.50 and the longer write costs $4. That longer option is the 1-hour TTL, the second cache lifetime that prompt caching offers.